# Counting unpushed commits across checkout styles

A Claude Code self-hosted session may have an init+fetch checkout with only `FETCH_HEAD`, a clone with `origin/*` refs, or a detached HEAD. One definition of "unpushed" serves all three: a commit on HEAD that neither `FETCH_HEAD` nor any `origin` remote-tracking ref can reach. When a repository has never been fetched and has neither kind of ref, no prompt is issued, so a read-only turn isn't flagged wrongly. The reference Stop hook `stop-hook-nudge.sh` (self-hosted environments are a Team and Enterprise public beta) applies the definition with this command, where `$base` is `FETCH_HEAD` or empty:

```sh
git rev-list HEAD --not $base --remotes=origin --count
```